**A new scanner joins the form-extraction job**

A form-extraction service sends scans to the Claude Messages API at sizes that fit its model, and the bounding boxes line up. Later a second scanner is added, and its larger files reach the API at dimensions that don't fit. Claude scales them down on the server, nothing fails, and the boxes drift. Moving to a model on another resolution tier can cause the same quiet shift. To have such requests rejected, add this field to each image block whose coordinates matter:

```json
"transformations": { "oversized_image": "error" }
```